IT told Ravi, a project coordinator, that Claude had been deployed to his Office apps yesterday afternoon. He has searched Excel on his Mac and his Outlook inbox and found nothing, so he is about to file a ticket.

The delay may be normal. After an admin finishes deploying the Claude for Microsoft 365 add-in from a custom manifest, it can take up to 72 hours to appear for assigned users. Ravi may also need to restart Excel, PowerPoint, Word, or Outlook to see it. The location depends on the app and platform. In Excel, PowerPoint, and Word, the add-in appears under Tools, Add-ins on Mac, and under Home, Add-ins on Windows. In Outlook, it appears in the message ribbon when an email is open, so Ravi needs to open a message before looking.